**I want to log each upload to Claude in our own table. What useful fields come back from the Python upload call?**

The object that `client.files.upload()` returns from the Claude Files API has three fields worth recording:

```python
import anthropic
from pathlib import Path

client = anthropic.Anthropic()
uploaded = client.files.upload(file=Path("report.pdf"))
print(uploaded.id, uploaded.size_bytes, uploaded.expires_at)
```

`id` is the identifier that you later pass as `file_id` in Messages API content blocks. `size_bytes` is the file's size in bytes. `expires_at` is the time the file expires, and it is `None` when no expiry was set. That `None` behavior applies to `client.files` with no beta header (SDK 0.124.0 or later); requests sending the older `files-api-2025-04-14` header get `expires_at` only when an expiry exists.